**Q: We're about to build a ticket-routing pipeline on `claude-haiku-5-5`, and my manager wants to know how long we can count on it. Someone on the team said it shuts off in October 2027. True?**

That's a misreading of the date. The retirement commitment for Claude Haiku 5.5 is "not sooner than October 7, 2027." That date is the earliest the model could be retired, and it isn't a scheduled shutoff. It falls one year after the release on October 7, 2026.

For planning, tell your manager that Claude Haiku 5.5 will stay available at least until October 7, 2027, and that its status is Active (latest). The Model deprecations page carries the retirement commitments for all Claude models.